**Migration note: moving Python middleware from `Anthropic` to `AsyncAnthropic`**

An application that switches to the asynchronous client of the Anthropic Python SDK has to convert its middleware as well, because `AsyncAnthropic` accepts only async middleware. Middleware is a function that the SDK calls with each outgoing request, so that it can act before the request is sent and after the response arrives.

The starting point is this synchronous logger:

```python
from typing import Any

from anthropic import Anthropic, APIRequest, APIResponse, CallNext


def logging_middleware(request: APIRequest, call_next: CallNext) -> APIResponse[Any]:
    print(f"-> {request.method} {request.url}")
    response = call_next(request)
    print(f"<- {response.status_code}")
    return response


client = Anthropic(middleware=[logging_middleware])
```

It prints the HTTP method and URL, forwards the request, prints the status code and returns the response. Four things change for the async client:

| Part | With `Anthropic` | With `AsyncAnthropic` |
|---|---|---|
| Declaration | `def` | `async def` |
| Forwarding | `call_next(request)` | `await call_next(request)` |
| Type of the next handler | `CallNext` | `AsyncCallNext` |
| Response type | `APIResponse` | `AsyncAPIResponse` |

The structure of the function stays as it was. The forwarding call still divides the body in two: the first `print` sits above it and runs on the way out, while the second sits below it and runs on the way back. The function still ends by returning either the response that the forwarding call produced or a replacement for it.

During the conversion, check every function in the middleware list and not only the logger, since a synchronous function left in the list is not accepted by `AsyncAnthropic`.